An example that lives in a notebook can use removed features just as a module can, such as `completions.create` from the Text Completions API dropped in `anthropic` Python SDK 1.x. In-scope notebooks are therefore upgraded too. The matching text sits in the JSON cell sources of the `.ipynb` file, where both the code strings and any `%pip install` line are changed. Each edit must leave the JSON valid.